Administrators who look after an nCino environment can replace clicking through the console with a conversation. They describe to Claude what they want to check or fix, and the work of managing and troubleshooting the configuration happens in that exchange. The marketplace listing that provides this connection between Claude and nCino is named the nCino MCP, and it describes its purpose as "Manage and troubleshoot your nCino configuration with Claude."